A workspace with ZDR and a workspace with 30-day retention are the two destinations for customer requests once a company on Claude Platform offers zero data retention (ZDR) to its customers ("end customers"). The first takes requests for end customers who are eligible, meaning they have a direct agreement with the company and meet Anthropic's eligibility criteria. The second, which has to be a different workspace, takes requests for end customers who aren't eligible. The split applies to the models that the company's Platform Zero Data Retention terms cover.